**Our backend is all TypeScript. Before we call Claude, I'd like to log how big each prompt is. What's the method, and is the result field camelCase too?**

The method is camelCase, but the result field is not. In the Anthropic TypeScript SDK you call `client.messages.countTokens` with an object holding `model` and `messages`, await it, and read `.input_tokens`:

```typescript
const resp = await client.messages.countTokens({model, messages});
console.log(resp.input_tokens);
```

In this snippet `client` is your Anthropic SDK client, `messages` is the prompt you want measured, and `model` is a model ID such as `claude-opus-5-6`. The call uses the Claude API's `count_tokens` endpoint. Because its counts are model-specific, give it the same `model` value as your inference request.